The portfolio-rebalance-review skill, part of Anthropic's Claude for Financial Advisors plugin for Claude Cowork, does not execute trades. It prepares a draft rebalance plan for the financial advisor to review, and its instructions tell Claude never to place an order. Every buy or sell the skill produces is framed as "a draft for advisor review — one plan for the advisor to weigh, not advice". The skill writes a single plan, and a second, alternative approach is drafted only when the advisor requests one.